**If I prototype against Claude Platform on AWS with a simple key and later switch to proper AWS credentials, will I have to change endpoints or rewrite requests?**

No. Claude Platform on AWS has two authentication methods, and both use the same base URL and request format.

The primary one is AWS IAM with Signature Version 4 (SigV4) request signing. It's the enterprise-native path and integrates with the IAM policies, roles and auditing you already have. The other is API key authentication, which fits simpler integration paths such as local development and scripts, like your prototype. Keys are generated in the AWS Console, and principals that use them need the `aws-external-anthropic:CallWithBearerToken` IAM action in addition to the permissions SigV4 callers need.